**Viewing requests to raise a spend limit**

When the ID of a spend limit increase request is known, a GET to /v1/organizations/spend_limit_increase_requests/{spend_limit_increase_request_id} fetches that one request. A GET to /v1/organizations/spend_limit_increase_requests, with no ID, lists them. The Anthropic TypeScript SDK offers these as `retrieve` and `list` on `client.organization.spendLimits.increaseRequests`, with the result types shown in the comments.

```ts
client.organization.spendLimits.increaseRequests.retrieve(spendLimitIncreaseRequestID) // -> SpendLimitIncreaseRequest
client.organization.spendLimits.increaseRequests.list({ ...params })                   // -> SpendLimitIncreaseRequestsPageCursor
```